**Already submitted by another organization** is the refusal that the developer portal for Anthropic's directory gives when you select **Submit for review** and a different organization has already submitted the same GitHub repository and folder. If your organization is the owner of that repository, email `directory@anthropic.com`. When the earlier submission is one you made yourself through the earlier Claude Console form, follow the process for moving an earlier submission to the developer portal.